# Glossary: five terms for working with Agent Skills in the Claude API

**Pre-built Agent Skill.** A capability supplied by Anthropic that adds specialized expertise to Claude. Typical tasks are creating documents, analyzing data and processing files.

**Skill identifier.** The short name that a Skill goes by in the API. Anthropic's four pre-built Skills are these:

| Identifier | Format | What Claude does with it |
|---|---|---|
| `pptx` | PowerPoint | Creates and edits presentations |
| `docx` | Word | Creates and edits documents |
| `xlsx` | Excel | Creates and analyzes spreadsheets |
| `pdf` | PDF | Generates PDF documents |

**Custom Skill.** A Skill that a developer builds to carry domain-specific expertise. The Agent Skills Cookbook contains examples of building one.

**Skills API.** The part of the Claude API that reports which Skills are available, so that a developer can check before relying on one. In the Python SDK, with `client` as an already configured client, this call lists every Anthropic-managed Skill:

```python
skills = client.skills.list(source="anthropic")
```

The result covers `pptx`, `xlsx`, `docx` and `pdf`, and for each one the API returns metadata, meaning a name and a description.

**Progressive disclosure.** The staged way in which Claude takes in Skill content. The first level happens at startup, when Claude loads each Skill's name and description to determine which Skills it has. That is the same metadata that the Skills API returns. The full instructions of a Skill are not loaded at this level.